An Etsy seller may paste a set of tracking numbers into chat, have an export from a carrier, or ask to complete or close orders. In the Order Management for Etsy plugin for Claude, one skill handles these requests by putting tracking numbers on the orders or marking them as shipped. The seller checks each match first. That skill is named add-tracking.